An operator who runs Claude Agent SDK agents in production and wants their telemetry delivered to the operator's own collector can have traces, metrics, and logs exported there. All three signal types are sent as OTEL data. In the Agent SDK, this export capability falls under the topic of observability, one of the concerns of hosting an agent on your own infrastructure.